**No alarms tripped before our machine failed, so there's nothing for the breakdown-diagnosis skill to find in the sensor logs, right?**

That conclusion is mistaken. The breakdown-diagnosis skill in Anthropic's Claude for Manufacturing plugin looks for excursions, trends and step changes, and not only threshold breaches. It pulls a configurable period of data from before the failure out of the historian, the system that logs temperature, vibration, pressure and spindle load at high frequency. Its reference gives the case of a vibration reading that climbs steadily for six hours without once crossing its alarm limit. That is "a bearing failing in plain sight," and a threshold check would report nothing at all.